Every night, an Agent SDK agent at a bicycle retailer generates inventory reports. Marco, who administers the server, found the reports gone each morning, because the container wrote them to an in-memory `tmpfs` mount that is cleared when the container stops. His quick fix was to give the agent write access to his home folder.

For output that must fully persist, a Claude Code or Agent SDK deployment should mount a dedicated volume and keep it separate from sensitive directories. Marco's home folder fails that test, since it may contain files like `~/.aws/credentials` or `~/.kube/config`, which even read access would expose.

He should set aside a volume that holds only the reports and mount that for the agent to write into. If he later wants to check changes before they are kept, an overlay filesystem is the option for that, as it holds writes in a separate layer to inspect, apply, or discard.